**Sizing a request that has running tool calls**

To estimate the input of a conversation with slow tools answered as `"running"`, adding up only your own text falls short. The Claude API inserts text into results that you neither write nor parse, the wait tool is part of the request, and a call can still reach Claude after a compaction summary. All three show up when you use token counting, which is supported with async tools and follows the rules of an ordinary Messages request.